# A Zoom PKCE Exchange in Sequence, Including an Interception Attempt

The Zoom plugin in Anthropic's `anthropics/knowledge-work-plugins` repository documents PKCE (Proof Key for Code Exchange, an OAuth 2.0 security extension) as a sequence involving a mobile app, the Zoom OAuth server and an attacker. The events unfold in this order.

**First, preparation.** The app produces a `code_verifier`, a random secret of 43 to 128 characters. It then hashes the verifier with SHA256 to obtain the `code_challenge`. The verifier is kept secret, and the challenge is what goes to Zoom.

**Second, the authorization request.** The app calls `https://zoom.us/oauth/authorize` with two PKCE parameters, `code_challenge={HASH}` and `code_challenge_method=S256`. Zoom keeps the challenge on record during authorization.

**Third, user approval.** The user authorizes, and Zoom sends back an authorization code.

**Fourth, the attack.** An attacker intercepts that code and tries to exchange it. The Zoom OAuth server rejects the attempt for a missing verifier. The plugin's guide notes that even with the intercepted code in hand, the attacker cannot generate a verifier that matches.

**Fifth, the legitimate exchange.** The app proves possession by sending the original verifier together with the code:

```
POST /oauth/token
  code={CODE}
  code_verifier={ORIGINAL}
```

**Sixth, verification.** Zoom computes `SHA256(code_verifier)` and checks whether it equals the `code_challenge` stored earlier.

**Seventh, tokens.** After that check, Zoom returns tokens to the app.